**Q: Message Batches on Bedrock? It's AWS, so I assumed yes.**

No. Two AWS offerings are easy to confuse here. Claude Platform on AWS is operated by Anthropic with same-day parity, and it supports Message Batches. Amazon Bedrock is a separate platform and does not.

Four features share this footprint, appearing only on the first-party Claude API and Claude Platform on AWS:

| Feature | Status on those two platforms |
|---|---|
| Message Batches | GA |
| Models API | GA |
| `inference_geo` (data residency) | GA |
| Advisor tool | beta |

Amazon Bedrock, Google Cloud Vertex AI and Microsoft Foundry support none of the four. GA in the table means generally available.